Tom went back to university at forty to study history part-time. After each study session with a chatbot he starts a fresh conversation, scribbles a few takeaways on loose paper, and loses track of them. He wishes he had a steady study companion and a record of his progress that keeps growing.

AI Fluency for students, offered on Claude Academy, teaches two setups that fit this wish. Learners find out how to configure an AI learning partner and a living learning journal, both meant to enhance their learning and not replace it. Setting these up is one of the course's stated outcomes. Tom should have an AI chat tool on hand for practice while he takes it; the course examples use Claude.ai, though any chatbot will work.